**Covering the whole month when fetching project names**

November 30 would drop out of a lookup that ended on that date, because the end date isn't included. The November 2026 request therefore starts on `2026-11-01` and ends on `2026-12-01`. Results also arrive in pages, so keep passing the returned `next_page` as `page` until it comes back `null`, unless the SDK or `ant` CLI does so for you. The parameters are `starting_date` and `ending_date` on Get Chat Project Usage and Get Project Usage, the Claude Enterprise Analytics API endpoints that name claude.ai projects.